**`CLAUDE_CODE_DISABLE_ARTIFACT` on a Claude Code self-hosted runner**

`CLAUDE_CODE_DISABLE_ARTIFACT=1` disables the Artifact tool in sessions on a Claude Code self-hosted runner, regardless of the organization's admin setting. It also drops the egress requirement for `*.frame.claudeusercontent.com`. The variable is unset by default, and the runner, which executes cloud sessions on your hosts, reads it from the environment only. Self-hosted environments are in public beta on Team and Enterprise plans.